**We're on Enterprise and turned off Claude Opus 5. Now Claude refuses Slack tasks that need someone's own calendar or email, even in threads on other models. Why?**

Claude Tag runs its checks on personal connector tasks (those using connectors on a member's own claude.ai account) on Claude Opus 5. With Claude Opus 5 disabled for an Enterprise organization, Claude declines those tasks no matter which model the thread runs on. Other work in the channel carries on. To fix it, an Owner or Admin opens the organization's **Models** page at `claude.ai/admin-settings/models` and turns Claude Opus 5 on under **Model access**. Leave it on for as long as members need their personal connectors in channels.